**Links in drawings in Claude Desktop on 3P**

Drawings, the charts, diagrams, and question forms that Claude shows in a conversation in Claude Desktop on third-party (3P), can open web links. When the user clicks in a drawing, it can open a link without asking, and the link's address can carry text from the conversation to that site. The app still asks first if there was no click, and for some links, such as an address of about 150 characters or more. Before Claude Desktop 19.28495.1, the app asks about every link in a drawing, except in a project chat.